Log files for a bakery's wholesale order planner keep growing, and much of the bulk is reasoning text that nobody reads. The planner calls Claude Sonnet 4.6 (`claude-sonnet-4-6`) with thinking turned on, and the developer wrote a filter that blanks the text before saving.

The Messages API can leave it out directly. On Claude 4.6 and earlier models, the `display` field of the `thinking` parameter defaults to `"summarized"`, so each `thinking` block carries a summary of Claude's thinking. The other value, `"omitted"`, returns the block with an empty `thinking` field.

`display` can be set with either `type: "adaptive"` (Claude decides how much to think) or `type: "enabled"` (legacy manual extended thinking), and Claude Sonnet 4.6 accepts both types:

```json
"thinking": {"type": "adaptive", "display": "omitted"}
```

An emptied block is still passed back to the API.